Kwame maintains a language school's mobile app, and he plans to upgrade the JavaScript package that gives it Zoom calls. He assumes that bumping one npm dependency updates everything underneath it.

The Zoom plugin's Meeting SDK React Native setup guide, part of the partner-built plugin in the GitHub repository anthropics/knowledge-work-plugins, gives him reason to check further. According to the guide, the `@zoom/meetingsdk-react-native` wrapper does not bundle the native iOS/Android Meeting SDK artifacts for all workflows. In some workflows the native pieces are therefore separate from the npm package.

The guide's instruction is short: "Keep wrapper and native Meeting SDK versions aligned." Kwame treats the upgrade as more than a single change. When he moves the wrapper to a new version, he also checks the native Meeting SDK versions used on iOS and Android so that they line up with it.